**Change plan: moving a Managed Agents workload from `unrestricted` to `limited` networking**

A team's Claude Managed Agents agent has `allowed_domains` of `["docs.example.com", "arxiv.org"]` on `web_search`, and its sessions will move to a cloud environment with `limited` networking.

**What changes.** The web tools run on Anthropic's servers, and `unrestricted` networking places no limit on them. Under `limited` networking, the environment's `allowed_hosts` starts applying to `web_search` and `web_fetch`, with the per-tool lists restricting them further.

**Step 1: cover every allowlist entry.** Session creation returns a 400 error if an enabled web tool's `allowed_domains` has an entry outside `allowed_hosts`. A session update that adds such an entry is rejected too. Both `docs.example.com` and `arxiv.org` therefore need a match.

**Step 2: write the hosts precisely.** A draft of `["example.com", "arxiv.org"]` fails. An `allowed_hosts` entry stands for a single exact host unless it begins with `*.`, which is stricter than a tool entry, where subdomains are included. Use `docs.example.com` or `*.example.com` in place of `example.com`.

**Step 3: expect new runtime behavior.** For a host that `allowed_hosts` does not match, `web_fetch` returns a `url_not_allowed` error result and `web_search` omits the results. Add any host the agent fetches from to `allowed_hosts`.

**If the 400 error appears.** There are two remedies: add the missing host to the environment's `allowed_hosts`, or remove the entry from the tool's `allowed_domains`.